Every time a shoe brand launches a sale, Leila copies the new promotion text into thousands of per-customer note files so that the chat assistant mentions it. A common memory pattern in Claude Managed Agents removes that chore. A memory store is a persistent directory of files that a session attaches, and a session may attach several.

Leila keeps one read-write store per customer, where the agent records sizes and tastes. Beside it she attaches a single read-only store of brand-wide knowledge, such as current promotions, sizing guidance and stock notes, which every session shares. In the session's `resources` list, the customer's entry uses `"access": "read_write"` and the shared entry uses `"access": "read_only"`. A session holds up to eight stores in total. The feature is part of the Claude Managed Agents public beta, so its API may change before general availability.